**I'm wrapping an MCP connection in a Python class. I want to connect in one method and use the connection in others, so it has to outlive the method that opened it. How is that usually done?**

Enter the `Client` context through an `AsyncExitStack` stored on your object. The Python "Build an MCP client" tutorial (MCP Python SDK 2.4.0 or higher) does this in its `MCPClient` class:

```python
from contextlib import AsyncExitStack
from mcp import Client, StdioServerParameters

class MCPClient:
    def __init__(self):
        self.client: Client | None = None
        self.exit_stack = AsyncExitStack()

    async def connect_to_server(self, server_command: list[str]):
        server_params = StdioServerParameters(command=server_command[0], args=server_command[1:])
        self.client = await self.exit_stack.enter_async_context(
            Client(server_params, mode="auto")
        )
```

The stack keeps the server connection open after `connect_to_server` returns, so later methods can list and call tools through `self.client`. The connection lasts until the class's `cleanup` method closes it.